**How do I actually give Claude Tag something to do? Is there a form or a command syntax I need to learn?**

Most tasks start with a tag and a plain request. Tag Claude in a thread and say what you want. Claude then reads what it needs, which means the messages and files in that channel plus any tools your team has connected, does the task, and posts the result in the same thread.

When the result is posted, Claude tags you back, so you stay part of the conversation. From there you can read what it sent, reply with a change you'd like, or hand the thread to a teammate to continue.